**Same tools, same prompt, two deployments of Claude Sonnet 5, very different tool-call counts. Which settings should I diff?**

Compare thinking and effort.

Thinking first: a deployment that sends `thinking: {type: "disabled"}` makes Claude Sonnet 5 less likely to reach for tools or to consider searching. Requests with no `thinking` field run with adaptive thinking, which is on by default for this model.

Then the effort parameter, which trades intelligence against token spend. In agentic search and coding, `high` (the default) and `xhigh` show substantially more tool usage.

As a baseline, Claude Sonnet 5 with default settings is more agentic than Claude Sonnet 4.6. It calls tools more readily and is quicker to run self-verification loops, in which it checks its own work.